Which cost center should carry the cost of a given claude.ai project? A Claude Enterprise organization can answer by labeling every project with a code from its existing scheme. One project might get `cost_code` set to `CC-4410` and another `CC-2075`, and reports then show usage and cost grouped under each code. These labels are called project tags, and the feature is in beta.